**Hitting the token limit earlier than before**

People in a third-party Claude Desktop deployment may run into their token limit sooner after updating, especially when they work in the Auto permission mode. Stopped requests and Auto mode's built-in safety check were added to the count, and Settings > Usage includes them in its figures as well. The limit affected is the one set with `inferenceMaxTokensPerWindow`, changed in v6.6395.0 on 2026-11-17.